The Admin API works with both kinds of Claude organization, but its scope depends on the kind. In a Claude Console organization, which is for building with the Claude API, it manages members, workspaces, and Developer API keys. In a Claude Enterprise organization, which is for using Claude apps such as claude.ai, it manages members and groups. Members appear on both lists.